Monday's batch of record reviews produced odd results, the session has since been archived, and someone proposes repeating the job to see what the agent planned. In Claude Managed Agents (beta) this never recovers the original, because the agent writes a new dynamic workflow for every new run. The repeat would reveal only its own plan. Monday's run can still be studied through its `workflow_run.created` phases and its threads' first inputs, provided that the conclusions are labeled as inferences.